Progress notes, one option of the thinking `display` field on the Claude API, are brief messages a model writes between tool calls. When the field is set to stream them, users can follow along as the work proceeds, which makes this the display option suited to an agent UI. Availability is limited by model: some Claude models write progress notes and others do not.